Before committing engineers to a beta feature, a startup founder likes to know whether other companies have adopted it. He was considering running an agent's tools in an environment his own team configures, and he asked whether anyone was already doing so on Anthropic's platform.

Anthropic named three. As of its May 26, 2026 recap of Code w/ Claude London, teams including Amplitude, Clay and Rogo were already building on Claude Managed Agents with self-hosted sandboxes. Self-hosted sandboxes, announced in public beta at that event, move tool execution to the customer's own infrastructure or to a managed provider, while the agent loop stays on Anthropic's infrastructure. For teams wanting to begin, Anthropic pointed to its docs and cookbooks.